**`auth.claude.com` sends some customers to the developer**

`auth.claude.com` gives the person an instruction of its own in one linked billing failure (Claude Platform OAuth, beta). When their organization is already connected to the app through another of the app's user profiles, it asks them to contact the developer with the error code. By the time `error=user_profile_already_linked` arrives on the redirect URI for that cause, the person has already been told this.